Each Monday, Lena, an events coordinator, scrolls through a week of her own notes to work out which favors she still owes colleagues. The notes already sit in a Slack channel she shares only with Claude Tag, the Claude that works in Slack.

She can replace the scrolling with a weekly sweep, scheduled by pasting one message into that channel:

```text
@Claude every Monday at 9am Pacific, read this channel and post one line per thing I said I'd do that isn't done yet, with how long it's been open. Check anything linked before calling it done. Keep listing each item until I mark it with a ✅.
```

The timezone belongs in the message because schedules run in UTC. The sweep reads this channel, so Lena has to keep forwarding or noting there the commitments she makes in other channels.